A developer adds background report generation to an accounting assistant built on Claude. She wants to answer the slow report call immediately and deliver the numbers later, but her installed Anthropic SDK has no type for either of these shapes:

```json
{ "type": "tool_result", "tool_use_id": "toolu_01", "content": "Report started.", "status": "running" }
```

```json
{ "type": "wait_20261101", "name": "wait" }
```

Both belong to async tools on the Messages API, supported by Claude Opus 4.8 and newer models. The `status` field set to `"running"` leaves a tool call open, and the wait tool lets Claude pause until a result arrives. The latest version of the SDK has types for both, while an older installation may lack them. Upgrading to the latest version supplies the types. A coding assistant working in someone else's project should ask that person before upgrading the SDK.